**True or false: five claims about the Claude Platform's July 2026 changes**

**"Mid-conversation system messages need a beta header."** False. A July 15, 2026 correction to earlier availability notes stated that no beta header was required. It listed Claude Fable 5, Claude Mythos 5 and Claude Opus 4.8, on the Claude API, Claude in Amazon Bedrock and Claude Models on Google Cloud (Google managed).

**"Because Claude Enterprise user management was in beta, every request needed the beta header."** False. In the Admin API beta released July 14, 2026, only group and custom-role requests required `anthropic-beta: ce-user-management-2026-07-13`. Member and invite requests took none. An Admin API key with the `read:org_audit` scope could also call every user-management `GET` endpoint.

**"Adding key expiration gave my existing keys an end date."** False. The July 8, 2026 feature applied when creating an API key or Admin API key in the Claude Console, with a choice of a preset, a custom duration or **Never**. Existing keys were unaffected. A related trap is the reminder: Anthropic emails the creator before expiration for keys with a lifetime of at least 7 days. The Admin API's List API Keys response reports the date in `expires_at`.

**"A `cmek_preserve` event always means a person acted."** False. The Access Transparency documentation, expanded July 10, 2026, clarified that the preservation event is written whether a human reviewer or an automated safety pipeline initiated the preservation. That update also added a filter example, an example payload and the reason codes `policy_violation_investigation` and `csae_report`.

**"Saved prompts had to be exported from the legacy Workbench."** True for anyone wanting to keep them. The July 17, 2026 announcement ended access to platform.claude.com/workbench on August 17, 2026. The updated Workbench at platform.claude.com/playground did not support saved prompts, variables or evals. Export was offered from the banner and under **Organizational Settings**.